`plugin_ids`, the list of a Bundle's plugins in the Claude Tag API (beta, Claude Enterprise organizations only), may contain at most 200 distinct IDs in any request that adds a plugin. Above that, the request returns `400` with `plugin_limit_exceeded`. The cap doesn't apply when nothing is added: a list longer than 200 can be sent back unchanged or shortened.